**Q: What is Wall-E at Eve Legal? Something their law firm customers use?**

Wall-E is an internal tool for Eve Legal's own engineers. It is the company's Claude-powered developer productivity system, and it is part of Eve building Claude Code into every engineering workflow. When a support ticket or production incident hits Slack, Wall-E spins up an isolated environment where Claude agent loops debug the issue and open a merge request. According to Anthropic's case study on Eve, which makes an AI-native platform for plaintiff-side law firms, this cut engineering triage from three to four hours down to minutes.